Deleting a calendar owned by a user in the Zoom Calendar API means sending DELETE to that calendar's path, an operation named `Deletecalendar`:

```
DELETE /calendars/{calId}
```

The same path accepts GET to retrieve the calendar (`Getcalendar`) and PATCH to update it (`Patchcalendar`). Creating a new secondary calendar uses no calendar ID in the path: it is a POST to `/calendars`, with the operation ID `Insertcalendar`. The Zoom plugin's Calendar reference in the anthropics/knowledge-work-plugins repository groups these under the calendars tag.